**Q: What would a Python function that turns refused content into a continuation message look like?**

For fallback credit (Claude Messages API, beta `fallback-credit-2026-07-01`), this helper drops `tool_use` blocks, strips trailing whitespace from a final `text` block via `model_copy`, and wraps the blocks in an assistant message:

```python
def continuation(content: list[BetaContentBlock]) -> BetaMessageParam:
    blocks = [block for block in content if block.type != "tool_use"]
    if blocks and blocks[-1].type == "text":
        blocks[-1] = blocks[-1].model_copy(update={"text": blocks[-1].text.rstrip()})
    return {"role": "assistant", "content": blocks}

details = response.stop_details
if details and details.type == "refusal":
    token = details.fallback_credit_token
    if details.fallback_has_prefill_claim:
        messages = [*messages, continuation(response.content)]
    response = client.beta.messages.create(
        model="claude-opus-4-8",
        max_tokens=1024,
        cache_control={"type": "ephemeral"},
        messages=messages,
        fallback_credit_token=token or anthropic.omit,
        betas=["fallback-credit-2026-07-01"],
    )
```

`response` starts as the first reply, sent with the same beta. The continuation message is appended only when `fallback_has_prefill_claim` is true; the retry passes the token in either case.